**Q: Submitted a Claude batch from Python. How do I know when it's done?**

Poll it. The Claude Batch API processes requests asynchronously, so your code has to wait for the job to end before reading results. In the Anthropic Python SDK, pass the batch's `id` to `client.messages.batches.retrieve` and check `processing_status` until it equals `"ended"`, sleeping between checks:

```python
import time

# batch is the object returned by client.messages.batches.create(...)
while client.messages.batches.retrieve(batch.id).processing_status != "ended":
    time.sleep(10)
```

This loop checks every ten seconds. Once it exits, read the output with `client.messages.batches.results(batch.id)`. Batches usually finish well inside the 24-hour window, but that window is an expiry rather than a delivery guarantee, so don't keep a user waiting on this loop.